The webhook example in the Zoom plugin's Marketplace Publishing & ISV Guide checks whether the sending Zoom account has installed the app. If no installation is found, it logs the unknown account ID and still returns HTTP 200. For an installed account it passes the event to `processEventForCustomer`, which dispatches on event names such as `meeting.started` and `recording.completed`, and then returns 200.

```javascript
const installation = await getInstallation(accountId);
if (!installation) {
  console.log(`Webhook for unknown account: ${accountId}`);
  return res.status(200).send(); // Still return 200
}

await processEventForCustomer(accountId, event, payload);

res.status(200).send();
```